**Claude won't post to the channel I named. What are the requirements?**

Check the target channel against Claude Tag's rules for posting outside the conversation where you asked:

- It must be a public channel in the same Slack workspace. Slack Connect channels and channels shared across workspaces are never allowed, wherever you ask from.
- If it includes guests, the **How should Claude work in channels with guests** setting covering that channel must be **Full access**.
- Claude must be a member. When asking from a channel, send `/invite @Claude` inside the target channel. When asking from a DM, approving the post adds Claude to it.

Where you ask matters too: from a private channel or a group DM, Claude can't post elsewhere.